**Read, embed, print: sending converted text to Claude**

Once a document exists as plain text on disk, three Python steps get a summary from the Claude Messages API without the Files API or any file ID. Read the file, embed its contents between a lead-in and an instruction, and print the text blocks found in `response.content`. The vehicle for the prompt is a user `text` content block.

```python
with open("document.txt") as f:
    text_content = f.read()

prompt = f"""Here's the document content:

{text_content}

Please summarize this document."""

response = client.messages.create(
    model="claude-opus-5-6",
    max_tokens=1024,
    messages=[{"role": "user", "content": [{"type": "text", "text": prompt}]}],
)

for block in response.content:
    if block.type == "text":
        print(block.text)
```